Two offices of a translation agency share one glossary-checking service. One deploys through Claude Models on Google Cloud (Anthropic managed), the other through Microsoft Foundry (hosted on Anthropic). Checking each term takes its own model round trip, and both offices want a fix that uses one shared model list.

Programmatic tool calling replaces the round trips: Claude writes code that loops over the glossary tool in a code execution container. Both platforms offer it through the Messages API, with the same models:

- Claude Fable 5.2, 5.1, 5
- Claude Mythos 5.2, 5.1, 5
- Claude Opus 5.6, 5.5, 5, 4.8, 4.7, 4.6, 4.5
- Claude Sonnet 5.6, 5.5, 5, 4.6
- Claude Haiku 5.5

Claude Mythos Preview is not on this list. Each request includes the code execution tool at version `code_execution_20260120` or later.